**Q: The Claude Console reports "Timeout" for my OpenTelemetry destination. Our collector cold-starts slowly. What's the time budget?**

Three limits apply when the Claude API delivers spans to your OTLP endpoint. On each request, the endpoint has 5 seconds to complete the TLS handshake and 5 seconds to send the response headers. The delivery as a whole times out after 10 seconds in total.

That 10-second figure includes any resend, such as the uncompressed one that follows when your endpoint rejects a gzip request with `400`, `406`, `415` or `422`. A slow first attempt leaves less time for the second.

Timeouts are retried later, but only a limited number of times. If all deliveries fail for 24 hours, the API disables the destination.